Making a second numbered list restart at 1 in the `docx` library requires a new numbering reference name, because the same reference continues counting (1,2,3 then 4,5,6). The DOCX Library Tutorial in Anthropic's resume-generator demo (claude-agent-sdk-demos) therefore asks for a unique name per numbered part, each defined in the Document's `numbering.config`:

```javascript
new Paragraph({ numbering: { reference: "second-numbered-list", level: 0 },
  children: [new TextRun("Starts at 1 again (because different reference)")] })
```

Bulleted lists use the same mechanism, never unicode symbols such as `new TextRun("• Item")`. Their level sets `text: "•"` and a format given not as the string "bullet" but as the constant `LevelFormat.BULLET`.